**We mirror container images internally. Can we skip `us-docker.pkg.dev` entirely when deploying the Claude Enterprise MCP tunnel stack?**

For installs and upgrades themselves, yes. Helm, cluster nodes, and Docker need 443 TCP to either `us-docker.pkg.dev` or your own registry mirror, so the mirror can take that role. Verification is listed differently. When cosign verifies before an install or upgrade, it needs 443 TCP to both `us-docker.pkg.dev` and `tuf-repo-cdn.sigstore.dev`, and no mirror alternative is given for it. With a mirror, then, your rules allow the mirror for Helm, the cluster nodes, and Docker, and allow those two public hostnames from wherever cosign runs.